The data engineers at a retail company already keep named AWS profiles on their workstations. Their team lead would like the desktop app to draw its credentials from one of those profiles so that no token has to be handed out.

Claude Desktop on 3P, the app configured for a third-party inference provider, has a setting for this. `inferenceBedrockProfile` is a string, available since version 1.2581.0 and labeled **AWS profile name**, that names the AWS profile to use for inference credentials. If the engineers' profile is called `claude-inference`, that name is the value.

The choice of provider decides whether it works. Bedrock Mantle ignores `inferenceBedrockProfile`: it has no named-profile support and authenticates with a bearer token, while the standard Amazon Bedrock provider uses the AWS SigV4 credential chain. The lead therefore configures the standard provider.